**`superseded by another registration`**

`superseded by another registration` is a relay message that can appear in the `[relay]` lines of `/tmp/mc-bot.log` in Agent Battle, the Minecraft workshop in anthropics/cwc-workshops. According to the workshop's `cwc-fix` command, it means that setup was run on two machines with the same copied repo or key. Removing `.relay-key` and restarting mints a fresh key on the current machine:

```bash
rm .relay-key && ./setup.sh --restart
```